Three kinds of change can be recorded by a memory version in Anthropic's beta API for memory stores: `"created"`, `"modified"` and `"deleted"`. Each memory version stands for a change made to a memory, and one of these three strings says what sort of change it was. The type that holds this value is `BetaManagedAgentsMemoryVersionOperation`.